An immediate charge can follow when a Claude Console organization saves automatic credit purchase settings. It happens if the balance is already at or below the figure in "When credit balance reaches." The charge lifts the balance to the "Bring credit balance back up to" figure and adds applicable taxes, and the usual "Turn on" or "Update" button instead reads "Turn on and purchase" or "Update and purchase." These fields open from the Billing page's Credit balance section through "Set up auto-reload," or "Manage auto-reload" once the feature, auto-reload, is on.